**`ScheduleWakeup` output in the Claude Agent SDK for TypeScript**

`ScheduleWakeup` returns `ScheduleWakeupOutput`, which in the TypeScript Agent SDK has three required fields describing the wakeup. `scheduledFor` is the wakeup's scheduled time as an epoch millisecond timestamp. `clampedDelaySeconds` is the delay that was used. `wasClamped` is a boolean stating whether the requested delay was clamped, that is, adjusted to fit within limits.

```typescript
// Required fields of the output
type ScheduleWakeupOutput = {
  scheduledFor: number;
  clampedDelaySeconds: number;
  wasClamped: boolean;
};
```